The API version attached to each Claude API request is fixed, in the Anthropic Ruby SDK, by the SDK's major version. Requests use whichever API version was current when that major version was released. `2026-10-21` is first used by version 2.0.0 of the `anthropic` gem. An application moves to a new API version by upgrading the SDK to a new major version.